Aisha is weighing whether her team's plugin earns its place. A good score alone wouldn't settle it for her, since Claude Code might do just as well on the task with nothing added. She wants to know whether a test can show the two situations side by side.

The claude.com changelog entry for `claude plugin eval` includes an example of that comparison. The command runs a plugin's eval suite against Claude Code and returns scored, reproducible results as JSON and an HTML report. In the entry's example terminal output, a case is scored both with the plugin and without it: one case scores 1.00 with the plugin and 0.33 without. Those figures belong to that single example case, so they say nothing about Aisha's own plugin. To see the command's options before running her suite, she types `claude plugin eval --help`.